**`__SYSTEM_PROMPT_DYNAMIC_BOUNDARY__` in Claude Code**

`__SYSTEM_PROMPT_DYNAMIC_BOUNDARY__` is a marker for a replacement system prompt in Claude Code, meaning text passed with `--system-prompt` or `--system-prompt-file`. Put it on a line with nothing else, below the instructions that are identical on every run and above the context that changes per run. The text above the line gets its own cache breakpoint.

```text
Instructions that stay the same on every run
__SYSTEM_PROMPT_DYNAMIC_BOUNDARY__
Context that changes per run
```

Claude Code v2.1.275 or later is required, and some setups need v2.1.334 or later.